"Toolbar falling off screen" is a Client View CSS fix in the Zoom plugin's Meeting SDK troubleshooting guide. The toolbar of the Zoom Meeting SDK for web can be cropped or pushed off screen when the Zoom UI exceeds the viewport. The fix pins the `#zmmtg-root` container to the full viewport and scales it to 0.95 from the top center:

```css
#zmmtg-root {
  position: fixed !important;
  top: 0 !important;
  left: 0 !important;
  right: 0 !important;
  bottom: 0 !important;
  width: 100vw !important;
  height: 100vh !important;
  transform: scale(0.95) !important;
  transform-origin: top center !important;
}
```